**Recognizing a managed-policy refusal in safety telemetry**

A Bash command refused by a deny rule in managed settings left a recognizable OpenTelemetry record in Claude Code v2.1.307 through v2.1.311: `category` `"managed_policy"`, `decision` `"reject"`, `decision_source` `"config"`, and `rule_source` `"policySettings"`. Its `reason_code` was `"rule:policySettings"`, while other checks gave reasons like `"mode:dontAsk"`, `"hook:PreToolUse"`, or `"classifier:auto-mode"`. Besides `"reject"`, the `decision` attribute could be `"accept"`, or `"sent_back"` if a hook blocked a result or the end of a turn. These attributes belong to `claude_code.safety_event`, which v2.1.312 and later don't send.